A useful bug report shows how to reproduce the problem, either with a test case or with a series of steps. It also states which version of the code was in use, lists any modifications that bear on the bug, and notes anything unusual about the environment or deployment. These four details are the examples given in the contributing guidelines of Anthropic's Prompt Engineering Interactive Tutorial, Bedrock edition, which ask reporters to supply as much information as possible.